**A quick check before debugging a Zoom Contact Center web integration**

When a Zoom Contact Center web integration misbehaves, a short round of checks on credentials, lifecycle order and event handling comes before any deep debugging. The partner-built Zoom plugin for Claude, published in Anthropic's knowledge-work-plugins repository on GitHub, supplies a checklist for that purpose. It is stored at `partner-built/zoom-plugin/skills/contact-center/web/RUNBOOK.md` and is titled the Contact Center Web 5-Minute Preflight Runbook.